**Q: Claude Code's Bash sandbox has a bunch of on/off switches that weaken it. How do I keep developers from flipping them?**

Set each one to `false` in managed settings, which locks it against developer changes. Eight keys in the `sandbox` object work this way: `filesystem.disabled`, `enableWeakerNestedSandbox`, `enableWeakerNetworkIsolation`, `allowAppleEvents`, `allowNestedUserNamespaces`, `allowNewRepositories`, `network.allowAllUnixSockets` and `network.allowLocalBinding`. Each key needs its own entry:

```json
{
  "sandbox": {
    "enableWeakerNestedSandbox": false,
    "enableWeakerNetworkIsolation": false,
    "allowAppleEvents": false,
    "allowNestedUserNamespaces": false,
    "allowNewRepositories": false,
    "filesystem": { "disabled": false },
    "network": {
      "allowAllUnixSockets": false,
      "allowLocalBinding": false
    }
  }
}
```

Developers would otherwise be able to loosen these in `~/.claude/settings.json` or with the `--settings` flag.